Someone who wants to plan, write, run and maintain software tests without leaving Claude can find an entry for that purpose in the Claude marketplace. The product is presented there as a quality assurance (QA) platform built for coding agents. Its name is TestChimp, and the marketplace entry is titled TestChimp MCP, at the address claude.com/marketplace/plugins/testchimp-mcp.